**I've never built an MCP server. How do I set one up so Claude Code receives my messages and can also answer them, and what order do things go in?**

What you're describing is a two-way channel, an MCP server that pushes events into a Claude Code session and offers a tool for replies. Construct the server first, register the tool handlers second, and connect last. In TypeScript with `@modelcontextprotocol/sdk`:

```ts
const mcp = new Server(
  { name: 'webhook', version: '0.0.1' },
  {
    capabilities: {
      experimental: { 'claude/channel': {} },
      tools: {},
    },
    instructions: 'Messages arrive as <channel source="webhook" chat_id="...">. Reply with the reply tool, passing the chat_id from the tag.',
  },
)

// register the tool handlers here

await mcp.connect(new StdioServerTransport())
```

`claude/channel` makes Claude Code register a notification listener, `tools: {}` enables tool discovery, and `instructions` tells Claude how to route replies. This feature is a research preview that Team and Enterprise organizations must explicitly turn on.